**Writing retry and alert logic around Claude Tag credential calls. Can I tell the different `400` responses apart by error code alone?**

Only partly, since one kind carries no code. In the Claude Tag API (beta, for Claude Enterprise organizations only), these three `400` cases look like this:

| Cause | Error code |
| --- | --- |
| Adding to a Bundle that already holds 100 credentials | `credential_limit_exceeded` |
| Updating or deleting a read-only credential | `credential_read_only` |
| Breaking a field limit, such as a `display_name` over 255 characters | None |

Give your handler a branch for a `400` that has no code, and check field sizes and entry counts when it fires. A 300-character `display_name`, for instance, lands in that branch and does not produce `credential_limit_exceeded`, even though a limit was exceeded.